Raw connection errors reach Claude whenever a parking-garage assistant, written in Go, fails to contact a bay sensor. Its developer would prefer Claude to read a short, useful sentence and looks for a point to step in after the failure.

The Go SDK's tool runner (beta), which calls handlers when Claude requests a tool, does not currently support intercepting errors before they are sent. An error returned from a handler is converted internally into a tool result with `is_error: true`.

The handler itself is the place to act. Deal with the error there and return a result instead of the error:

```go
if err != nil {
	return anthropic.BetaToolResultBlockParamContentUnion{
		OfText: &anthropic.BetaTextBlockParam{
			Text: "Sensor unreachable; bay status unknown.",
		},
	}, nil
}
```

Outside Python, no SDK logs a failed tool, so this branch is also where the garage's developer logs `err`.